Collect support requests that are unusual or complicated, put them in a test set of their own, and count how many Claude sends to the right place. At least 80 percent of these difficult tickets should be routed correctly. The result of this test is your measure of edge case handling, one of the standard criteria for using an LLM to route support tickets.